`content_block_start` announces a new content block in the Claude API's raw Server-Sent Events (SSE) stream. For a text block it carries a `content_block` object with type `text` and an empty `text` value. The words themselves arrive later, in `content_block_delta` events whose `delta` has type `text_delta`.

```
event: content_block_start
data: {"type":"content_block_start","index":0,"content_block":{"type":"text","text":""}}

event: content_block_delta
data: {"type":"content_block_delta","index":0,"delta":{"type":"text_delta","text":"Hello"}}
```

"Hello" is found at `delta.text` in the second event.